A topic given to the research agent in Anthropic's claude-agent-sdk-demos repository needs a place in the prompt of the `/research <topic>` slash command. The command file provides that place in its opening instruction, which asks for thorough research and ends with a placeholder instead of a fixed subject:

```
Research the following topic thoroughly: $ARGUMENTS
```

The placeholder, `$ARGUMENTS`, represents whatever topic accompanies the command, and the line begins the prompt in `research-agent/.claude/commands/research.md`.